Calling the Claude Messages API through Amazon Bedrock takes AWS credentials, and no Anthropic API key is sent. Anthropic's curl example for the beta endpoint supplies an access key ID, a secret access key, a session token and a region, and keeps the headers `Content-Type: application/json` and `anthropic-version: 2026-10-21`. The method is AWS SigV4, set up by the three lines below, the last of which names `bedrock-mantle`.

```bash
--user "$AWS_ACCESS_KEY_ID:$AWS_SECRET_ACCESS_KEY" \
-H "x-amz-security-token: $AWS_SESSION_TOKEN" \
--aws-sigv4 "aws:amz:$AWS_REGION:bedrock-mantle"
```